# Android and iOS bridges in the Zoom Meeting SDK React Native wrapper: a comparison

The Zoom plugin is a partner-built Claude plugin in the anthropics/knowledge-work-plugins GitHub repository, meant for planning, building and debugging Zoom integrations. Among its Meeting SDK references is a file of native bridge notes for the React Native wrapper. A bridge here is the platform-specific native code that sits between the React Native app and Zoom's SDK, and the wrapper has one for Android and one for iOS.

| Aspect | Android bridge | iOS bridge |
|---|---|---|
| Startup | Calls `ZoomSDK.initialize(...)` with `wrapperType = 2` | Initializes `MobileRTC` and the auth service, using `sdkAuth` with a JWT |
| `joinMeeting` and `startMeeting` | Resolve numeric result codes | Call native meeting service methods, then resolve or reject promises |

Startup is described with different names on each platform. For Android, the notes name the `ZoomSDK.initialize(...)` call and the value 2 for `wrapperType`. For iOS, they name two things that get initialized, `MobileRTC` and the auth service, and they identify the authentication call as `sdkAuth`, which is given a JWT (JSON Web Token).

Both bridges offer the same two meeting commands, `joinMeeting` and `startMeeting`, but the plugin describes their outcomes differently. On Android, each command resolves a numeric result code, so the outcome comes back as a number. On iOS, each command is passed to native meeting service methods, and its promise is either resolved or rejected. A developer writing shared React Native code for both platforms therefore has two outcome patterns to account for behind the same command names.